**Route matching in the MCP tunnel proxy: hostname only**

Route matching is the step in which the proxy of an MCP tunnel on Claude Platform (research preview) picks an entry from its `routes` map, which links subdomains or hostnames to upstream URLs. The match considers the hostname and nothing else. The request path and the query string play no part in selecting the route, and both are forwarded unchanged to the upstream MCP server.